**Why the first Slack message should name the repository**

To have Claude read GitHub code from Slack, write the repository's name into the opening message, as in "@Claude in acme/data-pipeline, ...". The reason lies in how Claude Tag sessions start: nothing is checked out in advance, and naming a repository in the request is the trigger for cloning it. The named repository also has to be among those an admin granted for that channel.